**Giving Claude its mailbox connection**

Search, triage, and calendar work in Claude for Outlook all rely on a connection to your mailbox. When that connection has not been made yet, the add-in's setup screen can say "Connect your mailbox". The button to use is "Connect mailbox", which hands you over to Microsoft's steps. Should Microsoft respond that an admin has to approve, your Microsoft 365 administrator needs a link from you, and "Copy link for your admin" provides it.